**AWS account won't verify in Anthropic's Verification Portal. Waited, retried, ruled out every cause the portal suggests. What's left?**

Look at your AWS organization's resource control policies. Such a policy can prevent principals from outside your AWS organization from assuming roles, and it's the thing to check when “Couldn’t verify access” persists during linking and nothing in the portal's own list of likely causes matches your situation.

Take the question to your AWS admins and phrase it precisely: is there a resource control policy that blocks principals outside our AWS organization from assuming roles? This check is specific to linking an AWS account; Azure subscriptions have a different one.